**Q: If a supplier-caused flag shows up with no lot, I'd expect `supplier-quote-request` to cast a wider net rather than guess at a smaller one. Is that how it's specified?**

That matches the contract in the claude-for-manufacturing plugin. `lot_number` identifies the implicated material lot, and it is a string or null whose absence degrades the handoff instead of blocking it. When the flag from `root-cause-capa` has no `lot_number`, `supplier-quote-request` widens the scope and says why it had to widen. The contract adds that it must never narrow the scope. A flag that does identify the lot looks like the worked example:

```yaml
lot_number: LOT-77219
lot_number_verbatim: "77219"
```